An architect designing a Model Context Protocol (MCP) SDK has sketched a plugin system for optional protocol features, then pauses to search for a mandated layout that he might be violating. SEP-2133, the Final MCP extensions proposal created 2025-01-21, mandates none. It does not prescribe how an SDK should structure or package extensions, the optional additions to the MCP specification. Maintainers may offer extension points, a plugin system, or any other mechanism they see fit, so his sketch is acceptable and two SDKs may well differ in approach. The freedom covers structure and packaging, while the same SEP still requires implemented extensions to be disabled by default with explicit opt-in. Since SEP-2133 preserves the design as accepted, the current specification decides anything changed afterwards.